Settings for a remote MCP server's tools can be applied at two levels when Claude reaches the server through the beta MCP connector in the Messages API. One level covers every tool on the server at once, as when `{"enabled": false}` switches to allowlist mode. The other overrides the default for individual tools, with each tool's name as the key. Both are optional fields of the `mcp_toolset` entry in `tools`: the server-wide defaults go in `default_config`, and the per-tool overrides go in `configs`.